**Q: Does a tool handler in Anthropic's Go SDK have to take a typed struct? I'd rather get the JSON that Claude sent and decode it on my own.**

A struct isn't required. With the `toolrunner` package, declare the handler's input type as `json.RawMessage` or `[]byte` and do the parsing yourself. This example passes such a handler to `NewBetaToolFromBytes`, the constructor that builds a `BetaTool` from a JSON schema, held here as bytes in `schemaBytes`:

```go
rawTool, err := toolrunner.NewBetaToolFromBytes(
	"process_data",
	"Process raw JSON data",
	schemaBytes,
	func(ctx context.Context, input json.RawMessage) (anthropic.BetaToolResultBlockParamContentUnion, error) {
		var data map[string]any
		json.Unmarshal(input, &data)
		return anthropic.BetaToolResultBlockParamContentUnion{
			OfText: &anthropic.BetaTextBlockParam{Text: "processed"},
		}, nil
	},
)
```

The call `json.Unmarshal(input, &data)` decodes the raw input into a map inside the handler.